A veterinary clinic's booking assistant has two things to hand over during a conversation: what the pet owner typed, and the open slots that the clinic's own calendar lookup returned. The developer searches for a separate route for each and finds none. In Claude Managed Agents (beta), both enter the session as events, through the same endpoint:

```
POST /v1/sessions/{session_id}/events
anthropic-beta: managed-agents-2026-04-01
```

This operation is SendEvents. The owner's text goes in as a user message, and the calendar output goes in as a tool result. The SDK method is `client.beta.sessions.events.send` in Python and TypeScript and `client.Beta.Sessions.Events.Send` in Go, and the SDK adds the beta header itself. To read the session's events, the app polls the paginated `GET /v1/sessions/{session_id}/events` or streams `GET /v1/sessions/{session_id}/events/stream` over SSE (server-sent events).